An engineering director has been told to keep records about a project that is now the subject of a lawsuit, but her team is still shipping that project. Can she talk about it in standups, and can she forward the instruction to her engineers?

Under the default hold notice template of the legal-hold skill in Anthropic's claude-for-legal litigation-legal plugin, the project work can continue. Custodians, the people who receive the notice, "may continue to discuss the underlying business subject matter with colleagues as needed for your work, but do not discuss this legal notice, the litigation, or legal strategy."

Forwarding is a separate matter. The template tells her to coordinate with the named legal contact before sharing the notice with direct reports or IT. Questions about the notice or her preservation obligations go to that same contact.